Marcus tests his mail alert script and gets a message reading "Location: undefined" because the sender never named a place. The Claude Agent SDK email agent demo shows a compact fix in its Meeting Request Extractor, a TypeScript listener that has Claude extract meeting fields from incoming email into an object called `details`. Fields such as `title`, `date`, `time` and `location` are optional there, so the handler assembles the text from an array:

```typescript
const meetingInfo = [
  `📅 Meeting: ${details.title || "Untitled"}`,
  details.date && `Date: ${details.date}`,
  details.time && `Time: ${details.time}`,
  details.location && `Location: ${details.location}`
]
  .filter(Boolean)
  .join("\n");
```

When a date, time or location is missing, its `&&` expression yields a falsy value, and `.filter(Boolean)` removes that entry before the lines are joined with newlines. The first line always remains, with "Untitled" standing in for a missing title.